**Leading indicators in the Acceleration phase**

The Acceleration phase, the third of four in a Claude for nonprofits rollout, has three leading indicators for admins to monitor as they scale. They are the percentage of weekly active users, the percentage of users with 10+ chats, and the project adoption percentage. Usage analytics can be viewed on Team and Enterprise plans.